**Q: I compress my request bodies before sending them to the Claude Messages API, so I figured the size limit wasn't a worry anymore. Why am I getting a 413?**

Compression doesn't get a request around the limit, because the decoded size is checked too. On `POST /v1/messages`, the error code `request_body_too_large_after_decoding` (HTTP 413) means the compressed request body exceeds the request size limit once it has been decoded. A body that is small on the wire can still be too large after it is expanded.

Problems with the encoding itself produce different codes, both with HTTP 400. `request_body_encoding_invalid` means the body is not valid for its `Content-Encoding`, and `request_body_encoding_unsupported` means that `Content-Encoding` is not supported.